**Who does MCP-wide threat modeling?**

General threat modeling and attack-surface analysis spanning the whole Model Context Protocol (MCP) are the responsibility of the MCP Security Interest Group (Security IG). Requirements from the financial sector, along with use cases about reviewing incidents, reach the Security IG from another group, which in turn consumes the resulting threat models. That other group is the Financial Services Interest Group (FSIG), and general threat modeling is outside its own scope.